**My PreToolUse hook just tweaks a tool's arguments, and now Claude Code refuses the call. What is going on?**

Check whether you're in auto mode and your hook returns `updatedInput` (the rewritten tool input) without a `permissionDecision` field. In that combination, Claude Code can deny the call when the server-side classifier review hasn't covered the input as your hook changed it.

You can recognize this denial by its wording. In interactive terminal sessions and VS Code sessions that connect directly to the Anthropic API, the denial contains this text:

```text
a hook changed this call's input after auto mode reviewed it
```